**Q: I applied the sample "hello" server for testing my MCP tunnel Helm install. What did it create, and what route should point at it?**

The optional sample adds three objects to the `mcp-tunnel` namespace:

- ConfigMap `hello-mcp-src`, which holds `hello_server.py`.
- Deployment `hello-mcp`, using the `python:3.13-slim` image and running `pip install --quiet mcp && python /app/hello_server.py`.
- Service `hello-mcp`, exposing port 9000.

Route to it in `values.yaml` under the name `echo`:

```yaml
gateway:
  config:
    routes:
      echo: http://hello-mcp:9000
```

The route name differs from the Service name, so Claude reaches the sample at `echo.<your-tunnel-domain>`. MCP tunnels on Claude Platform are in research preview.